**Upgrade checklist: what to fix in a repository for Claude Code 2.1.349**

Each item names something that may behave differently after the upgrade, followed by the fix.

- [ ] **Project plugins.** If the project's `extraKnownMarketplaces` are set up, interactive sessions won't load uninstalled plugins from its `enabledPlugins`. Have teammates install them or run `/reload-plugins`.
- [ ] **Personal plugins.** A plugin in your own `enabledPlugins` is no longer downloaded at startup when only the project declares its marketplace, or when the project sets custom environment variables. Run `claude plugin install`.
- [ ] **Sandbox paths.** Search `allowRead` and `allowWrite` for entries ending in a space. On macOS, Linux and WSL such an entry opens only that exact name, so strip spaces that don't belong.
- [ ] **Folder trust.** Where you trust only a folder inside the repository, Claude's `git status`, `diff` and `log` ask first, except in auto mode. Trust the top folder, or pass `--add-dir ~` if the repository is your home.
- [ ] **Git on Windows.** With `git` from Cygwin or MSYS2, auto mode assumes uncommitted work exists. Put Git for Windows first on `PATH` so it can check.
- [ ] **Agent names.** This one is a breaking change for the self-hosted runner. Without workspace trust, a session ignores a repository's agent named like a built-in one, for example `Explore`, together with its tool and turn limits. Rename the agent.
- [ ] **Design commands.** Standalone Claude Design has closed. Drop `/design-login`, `/design consent` and `/design revoke` from team notes, because they were removed, and note that `/design-sync` publishes only to Design System artifacts.